**A colleague told me that linking our bucket to the wrong Anthropic organization is harmless, since we can undo it and link again. True for Enterprise Frontier Safeguards?**

Don't count on an undo. With customer-owned storage for Enterprise Frontier Safeguards (EFS, in beta), a workspace's Sealed Safety Data goes to a bucket in your own cloud account, and the tie between that bucket and an Anthropic organization should be treated as permanent.

In the Claude Console, selecting the bucket for a workspace ties it to the organization you're in. In the Admin API, the first attach request that succeeds ties the bucket, its name, its KMS key, and its IAM roles to the organization that your key or token belongs to. Check the organization before either action.